**Q: Ten Standard seats on Claude Team. I was told linking our Console organization gets us the Build usage tier, but is that right for our size?**

Not with ten seats. At $20 USD per Standard seat, your pooled monthly API credit is exactly $200 USD, and the Build minimum applies only when monthly credits are over $200 USD. Your organization moves up to at least the Start tier, the minimum for any organization linked to an eligible Max, Ultra, or Team plan. Eleven Standard seats would produce $220 USD a month, which crosses the line for Build.

These are minimums. Apart from them, claiming the credits leaves your usage tier as it is, and the included credits don't count toward moving to a higher tier.